Rate limits under server-side fallback are counted model by model. In this beta feature of the Claude Messages API, a refused request is run again on a fallback model, and every attempt counts against the limits of the model that ran it. When the fallback model has no room left, the caller receives the refusal. The fallback model's limits therefore need to be sized for the number of refusals that the app expects.